Key takeaways are the centerpiece of the slide produced by S&P Global's funding-digest skill, a skill in its partner-built plugin in the anthropics/financial-services repository. Claude is told to distill the most important signals from the funding data into 3–5 concise, bullet-style takeaways, and each one should be a single sentence that is punchy and data-backed. One example the skill gives is: "Down-round activity ticked up: 2 of 6 late-stage rounds priced below prior valuations."